**Half our traffic uses Resumable Messages and half doesn't. Can a single helper continue paused turns for both?**

It can, provided it branches on whether the request enables the beta. `pause_turn` is the Claude Messages API stop reason for a server-tool loop that reached its iteration limit, and the continuation differs by mode.

For a request that enables Resumable Messages (beta), continue the paused response with its resumption token. A continuation that has Resumable Messages enabled but carries no token can return a 400 error, so don't route that traffic through a resend-only path.

For a request without the beta, append the response's `content` unchanged as an `assistant` message, keep the same `tools`, add no user message after it, and return the container ID if there is one.